**Decision guide: what to ask Claude for next in a volunteer program**

The right request to Claude depends on how far along a nonprofit's volunteer program is.

**Your systems are fragmented or missing.** Begin with Claude Academy's Operations use case "Create a volunteer management system," an exercise of about 15 minutes in Claude. It yields role descriptions, onboarding processes, communication templates and tracking tools that professionalize the program and help it scale. Claude suits the job because it can process complex information and synthesize frameworks, which brings a complete system within hours instead of weeks of assembling documents.

**You are tempted to plan for every future need on day one.** Build only the core infrastructure for the roles and volunteer numbers you have now. Extending it step by step while Claude maintains consistency is faster than producing everything at once, and faster than hiring consultants for each phase of expansion.

**The core system exists.** Continue the same conversation with a follow-up prompt:

| Need | Request to Claude |
|---|---|
| New positions | Role descriptions in the same detailed format as the existing roles, such as Curriculum Developer or Family Engagement Coordinator, or "add materials for [new role]" |
| Another number to track | "expand the tracking system to include [new metric]" |
| A measure of program effectiveness | An evaluation system: quarterly volunteer satisfaction surveys, annual impact assessment, retention metrics tracker, improvement planning template |
| More quality volunteers | Recruitment materials: one-page flyer, social media post templates, interest form, talking points for presentations |